# Worked example: from Marketplace credentials to a joined Zoom meeting

A developer wants a bot named "Bot" to join meeting 1234567890 with video off and audio on. The path below follows the quick start for the Zoom Meeting SDK for Linux in the Zoom plugin's `meeting-sdk/linux` skill (anthropics/knowledge-work-plugins).

Credentials come first. At marketplace.zoom.us the developer creates a Zoom Meeting SDK App, takes its Client ID and Secret, and generates a JWT token from them. An external meeting would also call for an OBF or ZAK token from the REST API. For raw recording, an optional Meeting Recording Token is available through the API operation `meetingLocalRecordingJoinToken`.

The same site provides `zoom-meeting-sdk-linux_x86_64-{version}.tar`, which is extracted with `tar xzf`. The `h/*` headers go to `demo/include/h/`. The `lib*.so` files and `qt_libs` go to `demo/lib/zoom_meeting_sdk/`, and `translation.json` goes to the `json/` folder there. Inside that library directory, `ln -s libmeetingsdk.so libmeetingsdk.so.1` creates a required symlink.

Initialization and JWT authentication follow, with heap memory mode selected for raw audio.

```cpp
#include "zoom_sdk.h"

USING_ZOOM_SDK_NAMESPACE

InitParam init_params;
init_params.strWebDomain = "https://zoom.us";
init_params.enableLogByDefault = true;
init_params.rawdataOpts.audioRawDataMemoryMode = ZoomSDKRawDataMemoryModeHeap;
InitSDK(init_params);

AuthContext auth_ctx;
auth_ctx.jwt_token = your_jwt_token;
CreateAuthService(&auth_service);
auth_service->SDKAuth(auth_ctx);
```

The join request waits for the authentication callback and is sent only on `AUTHRET_SUCCESS`, with the user type `SDK_UT_WITHOUT_LOGIN`.

```cpp
void onAuthenticationReturn(AuthResult ret) {
    if (ret == AUTHRET_SUCCESS) {
        JoinParam join_param;
        join_param.userType = SDK_UT_WITHOUT_LOGIN;

        auto& params = join_param.param.withoutloginuserJoin;
        params.meetingNumber = 1234567890;
        params.userName = "Bot";
        params.psw = "password";
        params.isVideoOff = true;
        params.isAudioOff = false;

        meeting_service->Join(join_param);
    }
}
```